**Deployed `processWrapper`, but Claude Code background sessions still skip our launcher. Why?**

Most likely the background supervisor was already running when you deployed it. The supervisor is the per-user process that hosts Claude Code's background agents, and it holds on to the launch configuration it started with. Since it outlives your shell, opening a new terminal doesn't replace it.

Stop it once the corporate launcher setting is in place:

```bash
claude daemon stop --any
```

The next time you run `claude agents` or use `--bg`, Claude Code starts a fresh supervisor, and that one honors the launcher setting. Include this step in your rollout, after the setting has been deployed.